The only copy of a print shop's current credential may be the file on its server, and the developer of its job-quoting assistant is about to write a new value there.

On a Docker Compose install of a Claude Enterprise MCP tunnel, storing a new connect token replaces `data/connect-token`. First make sure that your secrets manager holds the old token, and keep it there until it is revoked. Then run this from the deployment directory:

```bash
(
  sudo -v && printf 'Connect token: ' && read -rs TOKEN; echo
  [ -n "$TOKEN" ] && printf %s "$TOKEN" |
    sudo install -m 0400 -o 65532 -g 65532 /dev/stdin data/connect-token &&
    sudo ls -l data/connect-token
)
```

The file gets mode `0400`, with owner and group `65532`. A listing that shows the current time and a size above zero confirms the write. Stay in the same shell for the remaining steps.